**Q: I remember subagents in the Claude Agent SDK for TypeScript nesting five levels deep. After an upgrade, mine won't start subagents of their own. Did I break something?**

Your memory matches older releases, but the default changed. Version 0.3.217 of the TypeScript SDK lowered the depth cap from 5 to 1, which meant that subagents stopped spawning nested subagents by default. If your design depends on a subagent delegating to further subagents, set the `CLAUDE_CODE_MAX_SUBAGENT_SPAWN_DEPTH` variable to allow deeper nesting. That variable governs depth only. The same release introduced a separate limit on how many subagents run at the same time, controlled by `CLAUDE_CODE_MAX_CONCURRENT_SUBAGENTS`.